Claude Managed Agents, when self-hosted and used with Microsoft Foundry, take their legacy zero data retention (Legacy ZDR) status from an Azure subscription: the one that holds the Foundry resource. If Legacy ZDR is enabled for that subscription, the model calls made by the customer's server are covered in the same way as other Foundry calls. Legacy ZDR is off unless Anthropic has enabled it for the subscription.